**Q: What was Dolly planning to build next with Claude?**

Dolly CTO Owen Morgan said in Anthropic's Dolly case study that the education company's next focus was "personalized learning at scale." The Dolly team envisioned Claude in Amazon Bedrock helping generate fully personalized assignments based on each student's ability, prior knowledge and engagement patterns. It was also developing support for inquiry-based learning, with AI scaffolding open-ended questions and practical tasks aligned with proven educational frameworks. At the time of the case study, these were plans and work in progress rather than features described as released.